**Keeping a session's ID when resuming it in the background**

Resuming a conversation in the background used to produce a silent copy with a new ID every time, on Claude Code versions before v2.1.257. That release made it possible for the session to continue under its original ID, and added a `note:` line giving the reason whenever a copy was started instead. Resuming by name or path, resuming with a bare `--resume`, or using `--continue` still yields a copy, with that note. The form that can preserve the ID passes the session ID itself, and the result appears in agent view (research preview):

```bash
claude --resume <session-id> --bg
```